Lena maintains the component library at a travel company. Button styles exist in three places, and the colors in the design files disagree with the published package. She asks what an automated tool could do with such a mess. Bolt's design system agent, built by StackBlitz on the Claude Agent SDK, starts by taking in everything a company has: Storybook sites, GitHub repositories, npm packages, Figma tokens and documentation files. Lena would point the agent at all her sources, and it makes a thorough pass across each one. During that pass it resolves conflicts, maps design tokens and works out component variants. The product of this work is a consolidated intermediate representation of the full design system, one unified version in place of the scattered originals.